# Handoff note: the Ruby support bot

Hi Dana,

You are inheriting the support bot midway through its move to the Ruby SDK version for Claude API version `2026-10-21`. Four items remain.

**1. Compaction.** The bot uses the tool runner, and its conversations get long, so it relies on compaction (summarizing the conversation). The old `compaction_control:` option is gone. It had already stopped working in v1.74.0, where passing it raised an `ArgumentError`. Replace it with server-side compaction:

```ruby
runner = client.beta.messages.tool_runner(
  # ...
  betas: ["compact-2026-01-12"],
  context_management: {
    edits: [{type: :compact_20260112, trigger: {type: :input_tokens, value: 100_000}}]
  }
)
```

The number we used to give `context_token_threshold` now goes in the trigger's `value`. Keep it at 50,000 tokens or more if you tune it.

**2. Compacting on demand.** The product team wants a summary whenever a customer switches topics. A token threshold cannot see that, so call `compact_before_next_turn` on the runner at that point. The TypeScript equivalent, should the web team ask, is `runner.compactBeforeNextTurn()`.

**3. The model lookup.** One job still passes `betas:` to `client.models.list`. Ruby accepts this without raising, yet the `anthropic-beta` header is no longer set. Python would raise a `TypeError` and PHP would throw `Error: Unknown named parameter $betas`, but we get no signal. Move the call to `client.beta.models`, and expect `Anthropic::Beta::BetaModelInfo` back where you had `Anthropic::ModelInfo`.

**4. The tagging script.** It uses the legacy Text Completions API, which is removed from the Ruby SDK, and newer models and features don't support it. Rewrite it on the Messages API.